Claude Code 2.1.207 stopped honoring two kinds of settings when they live in files inside a repository. Auto mode no longer reads `autoMode` from the repo-resident `.claude/settings.local.json`; the value belongs in `~/.claude/settings.json` instead. Plugin option values, stored under `pluginConfigs`, are no longer read from the project-level `.claude/settings.json`. For `pluginConfigs`, only user settings, settings passed with `--settings`, and managed settings are honored.